**Once Claude is hooked up to Bitsight, it can change vendor records on its own, right? That makes me nervous.**

No, changes wait for you. The Bitsight MCP server, which connects Claude to the Bitsight API, does support write operations, such as creating an alert or updating a vendor record. Each one first shows you the exact action and its parameters, and it runs only after you explicitly confirm. If you ask Claude to update a vendor record, you see what is about to be changed and with which values, and nothing is written until you approve it.